**Briefing: what plugin developers get from the Claude directory portal**

**What launched.** Anthropic announced in its changelog a new submission portal for the Claude directory. Developers who are on paid Claude plans can now submit plugins to the directory through it.

**Protocol support.** The same changelog entry says that Claude supports MCP 2.0. It names two extensions that Claude supports with it, MCP Apps and Enterprise Managed Auth.

**Measurement after launch.** Usage analytics cover a plugin once it is live in the directory. They answer three questions:

- *How do installs break down?* Installs are shown by product surface and by version, so a developer can see which surfaces and which versions of the plugin account for them.
- *How much attention does the listing get?* The analytics report how often the listing is viewed.
- *How do people find it?* The analytics show which searches lead to the listing.

**Conditions to keep in mind.** Two conditions shape what a developer can expect. Submitting through the portal is a feature for developers on paid Claude plans, and the usage analytics describe a plugin once it has gone live. A team planning a plugin for the Claude directory can treat the paid plan as the entry point, and installs, listing views and searches as the figures it will have after release.